WebSocket troubleshooting in the plugin-dev toolkit's MCP (Model Context Protocol) server types reference covers two problems in Claude Code plugins. For connection drops, it advises implementing reconnection logic, checking network stability, verifying that the server supports WebSocket, and reviewing firewall settings. For message delivery problems, it advises implementing message acknowledgment, handling out-of-order messages, and buffering during disconnection.